**Avoiding a large diff built on a misunderstanding in Claude Code**

If Claude Code misreads a big request and starts editing, the mistake can spread into a diff covering twelve files. Catching it earlier means seeing Claude's intended approach before the code changes. The rule of thumb is file count: once the work reaches beyond a couple of files, it should be scoped first. Adding rate limiting to a public API is one such task. The Claude Code feature for this scoping step is plan mode, which two presses of Shift+Tab bring up.